**Polling session events with a plain `GET` in Managed Agents**

A `GET` on `https://api.anthropic.com/v1/sessions/$SESSION_ID/events` retrieves a Claude Managed Agents session's events by polling, as an alternative to the server-sent events stream. Results are paginated, and adding the `page` query parameter fetches the next page. The beta header `managed-agents-2026-04-01` goes on both calls.

```bash
HEADERS=(
  -H "Content-Type: application/json"
  -H "x-api-key: $ANTHROPIC_API_KEY"
  -H "anthropic-version: 2026-10-21"
  -H "anthropic-beta: managed-agents-2026-04-01"
)

curl https://api.anthropic.com/v1/sessions/$SESSION_ID/events "${HEADERS[@]}"

curl "https://api.anthropic.com/v1/sessions/$SESSION_ID/events?page=page_abc123" "${HEADERS[@]}"
```